# Troubleshooting: a streamed Claude chat response starts with a blank screen

**Symptom.** A chat application streams its Claude API requests, thinking is on, and users still stare at an empty reply for several seconds.

**Why streaming alone did not fix it.** Streaming lets a person begin reading at the earliest visible output rather than after the final one. It helps only once there is visible output. If the model thinks first, the stream may carry nothing to show for its opening seconds.

**First check: the `display` field.** This field on the thinking configuration determines what is streamed during the thinking phase. Find out what the request has in effect.

- *It is set so that nothing readable streams.* The blank period is then expected. This choice can bring the final text forward, but it does not trim the thinking, which runs to completion either way. Any gain is limited to when the text after the thinking begins.
- *It is set to a readable summary, and the screen is still blank.* A summary is the natural option for chat, but its delivery depends on the model. On some Claude models it is sent only when thinking has ended, and in that case it occupies none of the wait.

**How to tell the second case apart.** Log when summary content first reaches the client and when the answer text begins. A summary that shows up just before the text, with silence ahead of it, matches end-of-thinking delivery.

**Next step.** Where the summary arrives late on the current model, compare it with streaming nothing readable, timing both on the application's own requests before choosing.